Active (legacy) is the lifecycle status that Claude Sonnet 5 holds on Claude Platform. The label means that the model, released on June 30, 2026, can still be called but is no longer the current model in the Sonnet line. That position belongs to Claude Sonnet 5.6, and Anthropic suggests that developers consider migrating to it. Retirement of Claude Sonnet 5 will come no sooner than June 30, 2027, which is an earliest date and not a scheduled shutdown.